**Q: How would I find out that cert renewal broke on a Helm release of the Claude Enterprise MCP tunnel stack, ideally before users notice?**

Use two signals. The `mcp-tunnel-cert-renew` CronJob runs the server certificate renewal, so set an alert on its failed Jobs. Then read the certificate's expiry date from the `mcp-tunnel` secret:

```bash
kubectl -n mcp-tunnel get secret mcp-tunnel -o jsonpath='{.data.tls\.crt}' | base64 -d |
  openssl x509 -noout -enddate
```

While renewal works, the printed date stays about 30 days away or more. A nearer or past date means the certificate didn't renew or has expired. If your install has another install name, put it in place of `mcp-tunnel`. This check doesn't apply to installs that use your own server certificate, which you renew yourself.